The identity of the person behind a Security posture attestation is available to an Enterprise Admin API key under two conditions. First, the endpoint has to return it for the Claude Enterprise organization. Second, the key needs a qualifying set of scopes: either the two Compliance API scopes `read:compliance_user_data` and `read:compliance_org_data` held together, or the security audit scope `read:org_audit`.